The founder of a market-research newsletter estimates costs in a spreadsheet that assumes one API call per briefing. The request count is higher, because `claude-fable-5-1` finishes some briefings over several calls and the app resends those that fail.

This follows from Resumable Messages, the Claude API beta behind the header `resumption-2026-10-08`. A single turn can span multiple requests: the first one, then resuming requests that send a resumption token along with the turn's blocks. The feature has dedicated pricing rules for billing those requests, so the estimate should be based on them.

Retries belong in the spreadsheet too. A resuming request that fails with a 429, a 5xx or a stream `error` event is sent again with the same token. Every retry that the API serves is billed, produces new output, and can run server tools a second time.